Comic-book writers using a scripting tool see dialogue appear line by line from `claude-opus-5`. On requests where that model stops with a refusal mid-page and a second model carries on, the tool's developer finds the second model's input larger than he predicted, and he opens a bug about tokens being counted twice.

This is the expected accounting for server-side fallback, the feature that moves a refused request to another model. In a stream, text the first model wrote is counted in two places: in that model's output tokens, and again in the fallback model's input tokens. Both figures appear in `usage.iterations`, on the entry for each attempt.

He should leave both counts in his estimate and price each entry at its own model's rates. Server-side fallback is a beta feature on the Claude API and Claude Models on Google Cloud (Anthropic managed), with the header `server-side-fallback-2026-07-01`.